# Controlling Which URLs Web Fetch May Retrieve in the Claude Messages API

Web fetch in the Claude Messages API may fetch URLs from a defined set. The `WebFetchURLSources` object determines which sources contribute to that set.

Each key of `WebFetchURLSources` is a tagged variant, meaning that its value is one of a fixed group of named options. The `user_input` key has two options, `all` and `none`. The object also has two tool filters, and each of them has four options:

- `all`
- `none`
- `only`, which takes only the results of the named tools
- `except`, which takes every result but those of the named tools

The `only` and `except` options work with named tools. A filter names them in its `tools` list, where each entry is a `WebFetchURLSourceToolReference`. The entry has two fields, `type: "tool_reference"` and a string `name`. An entry for a hypothetical tool called `catalog_lookup` looks like this:

```json
{"type": "tool_reference", "name": "catalog_lookup"}
```

One condition applies to every such entry: the tool it names must be declared in the `tools[]` of the same request. The entry above therefore needs `catalog_lookup` to appear in that request's `tools[]`.

Errors in web fetch results have their own type, `WebFetchToolResultErrorCode`, which has ten possible values. Three of them are `"invalid_tool_input"`, `"url_too_long"` and `"url_not_allowed"`. Code that branches on this type has seven further values to account for beyond those three.